The staff of a science museum want audio-guide scripts for 3,000 exhibits by opening day. Their developer handed all the requests to Claude at once and now keeps asking for the output too early, with no idea whether the work is done.

A job submitted through the Message Batches API, which processes many Messages requests asynchronously, is called a Message Batch, and it reports its own stage in the `processing_status` field. A new batch shows `in_progress`. The value becomes `ended` only after every request in the batch has finished processing, and at that point the results are ready.

In the Python SDK, the check looks like this:

```python
import anthropic

client = anthropic.Anthropic()
batch = client.messages.batches.retrieve("msgbatch_01HkcTjaV5uDC8jWR4ZsDV8d")
print(batch.processing_status)  # "in_progress", later "ended"
```

The developer should fetch the scripts once `ended` appears.